Marketing lead Ben has a mockup for a developer tool built on the Claude Agent SDK. The splash screen says "Claude Code Agent" above text-drawn artwork styled after Claude Code, because the team thinks the resemblance will reassure buyers.

Both elements break the branding guidelines for partners integrating the Agent SDK. The names "Claude Code" and "Claude Code Agent" are not permitted. Claude Code-branded ASCII art is also ruled out, along with visual elements that mimic Claude Code. A product built on the SDK should maintain its own branding, and it should not appear to be Claude Code or any other Anthropic product. Ben's team needs to replace the name and the artwork with its own identity. If they are unsure whether the revised design complies, the Anthropic sales team takes questions about branding compliance at https://www.anthropic.com/contact-sales.